Variant directory naming follows a strict rule in the full eval report viewer of the claude-api skill (`build-report.mjs`). Only `baseline` and names of the form `v<N>` are read, and any other directory is skipped with no warning. The header's variant count exposes the problem: after running a baseline plus one variant, a count of "1 variant" means one directory was dropped. Rename that directory and rebuild the report.